`budget_tokens` is a Messages API setting only. It defines the thinking budget for extended thinking, a deprecated Claude feature, and Managed Agents provides no equivalent. Developers who use Managed Agents set effort on the agent's model instead. On Claude 4.5 models, Managed Agents turns on manual thinking itself with a fixed budget that can't be changed, and on newer models it uses adaptive thinking.